**Worked Example: From a Query to a Saved Project with DrugBank in Claude**

Suppose an analyst wants to know where her company's modality might improve on existing drugs. She uses the DrugBank plugin for Claude, which connects Claude to DrugBank's Biopharma OS.

**Step 1: Look for modality-fit targets.** She asks for validated targets whose incumbent drugs carry liabilities that her modality could address, a use that DrugBank's marketplace listing names.

**Step 2: Benchmark the incumbents.** For one drug class that interests her, she asks for a safety benchmark. The plugin can compare the class's mechanisms, approval status, safety profiles, drug-drug interactions and categorized trial stop reasons.

**What runs during steps 1 and 2.** Both steps are queries, and querying changes nothing, because it is read-only. Usage guides are loaded by `list_drugbank_skills` and `get_drugbank_skill`. The data schema comes from `explore_schema`, and structured results come from `run_query`.

**Step 3: Keep the findings.** She asks Claude to put the work in one of her own DrugBank projects, a page of data and note blocks. The connector writes there on request, and her administrators can limit which actions are allowed. The listed project tools are `create_project`, `list_projects`, `get_project`, `update_project_overview` and `set_project_status`.

**Step 4: Work on the blocks.** The block tools include `add_data_block`, `add_note_block`, `update_data_block`, `update_note_block` and `refresh_data_block`. The remaining ones are `get_block`, `move_block`, `restyle_block`, `remove_block` and `mark_block_reviewed`.